A middle school teacher has one cart of lab supplies and dreads the thought of setting up three different experiments for three groups. Rule R6, "Invisible modifications," in the science reference of Anthropic's `k12-lesson-differentiation` skill removes that need: "Same phenomenon, same investigation, same core explanation task across levels. Only the supports differ."

All tiers (below, at and above) observe the same phenomenon and investigate with the same materials and procedure. In the integrated lesson plan, the shared investigation and phenomenon appear once under "ALL STUDENTS." Each tier block then shows only what differs: scaffolds, conferring prompts and extension. The skill tells Claude not to restate the full investigation text in every tier block, but to reference it and describe only the differences. The teacher sets up a single investigation and reads the tier blocks for the supports each group needs.